**Q: For extra safety I want both a JSON schema and a hand-written `{` to start Claude's reply. Belt and braces, right?**

Choose the schema and skip the brace. Starting the reply with your own final `assistant` message is a prefill, and structured outputs are its alternative in the Claude Messages API, not an add-on. On Claude 4.5 and earlier models, a prefilled request that also sets `output_config.format` returns a 400 error, and all other models reject a prefill anyway.

Structured outputs alone make the response follow your JSON schema. Put an `enum` in the schema and a value is limited to your fixed options as well. The exception is capitalization on Claude 5.5 and earlier models, so allow for that when you compare values.